**The two fixes for `thread_fingerprint_mismatch`**

When `error.details.error_code` reads `thread_fingerprint_mismatch`, a request in a Claude message thread has changed one of the thread's fixed fields, the settings that must match from request to request. The status is 400. Message threads are the Messages API beta (header `message-threads-2026-08-12`) that stores a conversation server-side so later requests carry only new messages. If the change was accidental, restore the earlier setting and send the request again. If it was intended, start a new thread with `"thread": {"type": "create"}` and the full conversation. A top-level `cache_control` is one such fixed field.